Three months of sustained contribution to a Model Context Protocol (MCP) working group, whether as code, reviews, documentation or specification text, satisfies only the first of three conditions for advancing beyond Participant. The contributor also needs a nomination from a Lead or from someone who already holds the tier, and 7 days must pass without an objection from the Leads, Core Maintainers or Lead Maintainers. Meeting all three makes the person a WG Member. An interest group follows this path only if it has adopted that tier.